**Q: My understanding is that `/new-sdk-app` installs the SDK itself, so I don't need to look up the current version first. Correct?**

Correct. The `/new-sdk-app` command in Anthropic's Agent SDK Development Plugin checks for the latest Claude Agent SDK version and installs it. It handles three other setup jobs as well. It creates the necessary project files and configuration. It sets up the environment files `.env.example` and `.gitignore`. It also provides a working example tailored to your use case, rather than leaving the project empty. The plugin supports both Python and TypeScript projects, and the command asks which language you want.